A program manager at a tooling company is drawing up a roadmap and needs to know when the rebuilt debugging tool for Model Context Protocol (MCP) servers is supposed to reach each stage. Her spreadsheet has a single vague cell that says "sometime this year."

The charter of the MCP community's Inspector V2 Working Group gives her a finer breakdown. It lists seven success criteria across three deadlines. Two fall at the end of Q1: the Web UI and the finalized Inspector Core architecture. Four fall at the end of Q2: merging Inspector Core, merging the CLI and TUI Inspectors, deprecating the existing Inspector, and general availability. One falls at the end of Q3: Inspector Core on MCP TypeScript SDK V2, which depends on the TypeScript SDK Working Group's schedule. She replaces the one cell with three rows and marks them as targets.